Wanting a Haiku model for a Messages API chat that is summarized automatically leaves one choice: Claude Haiku 5.5, the sole Haiku entry for threshold compaction (beta) through that API. The picture widens with Claude Managed Agents, where compaction is always on. On the Claude API, Claude Platform on AWS, and Claude Models on Google Cloud (Anthropic managed), the Managed Agents lists add an older model that the Messages API lists never include, Claude Haiku 4.5.